Kenji, a DevOps contractor, prefers typing commands himself over following a chat-based guide. He wants to schedule a daily error summary for a client and see one result immediately.

The Sentry triage quickstart for Claude Managed Agents (`managed-agents/sentry` in anthropics/claude-quickstarts) can be set up without Claude Code:

```bash
ant auth login
uv sync
./agents/setup.sh --org <org-slug> --project <project-slug>
uv run python deploy.py
uv run python run_now.py
```

Instead of `ant auth login`, Kenji can put `ANTHROPIC_API_KEY` in `.env`. If he omits the `--org` and `--project` flags, `setup.sh` prompts for them. `deploy.py` schedules the agent for weekday mornings at 9 AM Eastern. The final command is a manual run: it streams the session and downloads `TRIAGE_REPORT.md` to `reports/<session_id>/`.